`evaluate(prompt, content, task)` is the reviewing step of the Python evaluator-optimizer recipe in the Claude Cookbook (December 2024). It builds a prompt from the evaluator instructions, the original task and the candidate answer held in `content`. The helper `llm_call` sends the prompt to the model, and `extract_xml` reads the `<evaluation>` and `<feedback>` tags from the reply. The function returns `(evaluation, feedback)`, and the recipe's version also prints both.

```python
def evaluate(prompt: str, content: str, task: str) -> tuple[str, str]:
    full_prompt = f"{prompt}\nOriginal task: {task}\nContent to evaluate: {content}"
    response = llm_call(full_prompt)
    evaluation = extract_xml(response, "evaluation")
    feedback = extract_xml(response, "feedback")
    return evaluation, feedback
```